A content designer keeps reading the same complaint about her company's text generator: a classroom lesson and a board update both come out sounding like an advertisement. She asks whether changing the underlying model has ever helped with this.

It did for Gamma, an AI-powered presentation platform, according to Anthropic's customer story. When Gamma tested Claude 3 Haiku against its previous large language model (LLM), users responded particularly well to Claude's voice and tone. Co-founder Jon Noronha described the earlier problem: "People had been frustrated that the tone of all of these presentations sounded the same." He called the previous LLM's tone "very salesy." Gamma's users appreciated two things in Claude 3 Haiku's writing, its more neutral tone and its ability to adapt to different audiences. In the same test, positive feedback for advanced use cases increased 30%.